**Q: Our contract-analysis agent ran on Claude Opus 4.5 with a 200k ceiling and hand-rolled parsing of tool calls. What changes for those two pieces on Claude Opus 5.6?**

The ceiling rises and the parser should be replaced. Claude Opus 5.6 has a 1M-token context window, up from 200k on Claude Opus 4.5 and Claude Opus 4.1, and you get it without sending a beta header.

For tool calls, Claude Opus 5.6 might escape Unicode characters or forward slashes differently than those two models did. Hand-written parsing that expects one particular escaping can be thrown off by that. Read each tool call's `input` with a standard JSON parser instead. In the C# and Go SDKs the field is `Input`.